After renaming a package across thousands of files, a backend developer traces git calls and finds that Claude Code's changes pane has started running a command it did not run before. The command is a `--shortstat` count, and the diff mod, the plugin behind `/diff`, uses it only in one situation: after a listing of changed files too long for the host to return whole.

From then on, later fetches of that base (the point the working tree is compared against) run `--shortstat` first. They list files only when it counts 500 changed files or fewer.

The built-in panel behaves differently. It runs `--shortstat` first, or in the same git after a short listing of that base. The mod's usual fetch takes its totals from the rows of `git diff --numstat` instead.